**What's the smallest Python program that talks to Claude?**

*First time trying this. What do I install, and where does the answer show up?*

Install the Anthropic Python SDK, whose package name is `anthropic`:

```bash
pip install anthropic
```

Then create a client with `anthropic.Anthropic()` and send a Messages API request through `client.messages.create`. This example asks Claude Opus 5.6:

```python
import anthropic

client = anthropic.Anthropic()
message = client.messages.create(
    model="claude-opus-5-6",
    max_tokens=1024,
    messages=[{"role": "user", "content": "Hello, Claude"}],
)
print(message.content)
```

The call passes three arguments: `model` holds the model ID, `max_tokens` is set to 1024, and `messages` is a list with one user turn written as a dictionary of `role` and `content`. Claude's reply is found in `message.content`, which the last line prints.